**My RAG pipeline rambles and adds examples that the reference answer never had. I assume the judge in the Claude Cookbook RAG guide would fail that?**

It did not in the recorded run of that retrieval augmented generation guide (July 2, 2024). There, the Claude 3.5 Sonnet judge marked a Generated Answer correct when it contained all the critical information from the reference Correct Answer and contradicted nothing. Extra details, examples and additional metrics were not held against it.

One question's reference named three elements: accuracy, cost and speed. The Generated Answer covered all three, calling speed "response time", and added F1-score, consistency and interpretability. The judge treated the additions as supplementary and returned `<is_correct>true</is_correct>`. Results can differ when the evaluation is re-run on current models.